A graduate student using Claude Code to clean up analysis scripts saw an action get blocked in auto mode. Knowing that blocked actions can normally be approved later, he typed `/permissions`, opened the **Recently blocked** tab, and found nothing there for it.

The empty list points to a different kind of block. In auto mode, a classifier model reviews Claude's actions and returns a verdict. Sometimes it returns none: either a safety check that is separate from auto mode refuses the classifier's own request, or the classifier's response doesn't parse. In both cases Claude Code blocks the action but leaves it off the **Recently blocked** tab, so he can't approve it from there. Each of the two cases shows its own message. An ordinary block, where the classifier did reach a verdict against the action, is the kind that the tab lists.